An issue scored between 91 and 100 counts as critical. That band is the top of a 0-100 scale for scoring problems found in general code review, such as bugs, style violations and CLAUDE.md compliance issues. Within the PR Review Toolkit plugin in Anthropic's `claude-plugins-official` repository, the agent that scores issues on this scale is `code-reviewer`.